`RotateWebhookSecret` is the one webhook action on Claude Platform on AWS whose verb is not create, get, list, update or delete. The full AWS IAM set, under the prefix `aws-external-anthropic`, maps to routes as follows:

| Action | Route |
| --- | --- |
| `CreateWebhook` | `POST /v1/webhooks` |
| `GetWebhook` | `GET /v1/webhooks/{id}` |
| `ListWebhooks` | `GET /v1/webhooks` |
| `UpdateWebhook` | `POST /v1/webhooks/{id}` |
| `DeleteWebhook` | `DELETE /v1/webhooks/{id}` |
| `RotateWebhookSecret` | `POST /v1/webhooks/{id}/regenerate_signing_secret` |